**Now that Claude accepts `role: "system"` messages inside the conversation, should I stop using the top-level `system` field altogether? I'd love to have just one pattern.**

Keep using it. Instructions you know before the conversation begins, such as a persona or a house writing style, belong in the Messages API's top-level `system` field. There they are part of the stable prefix, so later turns hit the prompt cache. Mid-conversation system messages solve a different problem: instructions you discover you need partway through a session.

The top-level field is also the fallback. If your model doesn't support mid-conversation system messages, either migrate to one that does, such as `claude-haiku-5-5`, or put the new instruction in `system`. In the second case, expect each edit to invalidate the cache for everything that follows.